Marisol, a grant writer, has hit two different walls with Claude and assumes they are the same problem. On Monday she was told to wait before sending more messages. On Thursday one very long chat full of pasted reports ran short of room. These are two separate kinds of limit. The first is a usage limit, which controls how much she can interact with Claude over a specific period of time. The second is a length limit, which relates to Claude's context window, the amount of information Claude can work with in a single chat. To tell them apart, she can ask what ran out. If her allowance for the period is spent, she waits for a reset. If one conversation holds too much content, she is dealing with the context window.